The **Linked accounts** view in Anthropic's Verification Portal (`portal.anthropic.com`) shows an end customer the user profile they have linked. A user profile is created by a platform built on Claude Platform to identify one end customer's traffic, and the customer connects it to their own Anthropic organization through an enrollment link. Once that connection is made, the profile is visible to the customer in this view.